Before vaulting a secret for a Claude Managed Agents sandbox, ask whether the client sends it as is or computes something from it. A key sent in a header can be swapped in as the request leaves. A signature calculated inside the sandbox, as an AWS SigV4 client produces, is derived from the opaque placeholder that stands in for the secret, and the service turns the request down. The limit follows from egress-only substitution, which is how `environment_variable` credentials are delivered.